**Q: Can I send 44100 Hz audio through a Zoom Video SDK virtual mic on Windows?**

No. The SDK requires exactly 32000 Hz. The Zoom plugin's "Send Raw Audio" example (anthropics/knowledge-work-plugins) lists using 44100 Hz instead of 32000 Hz among its common issues, under "Wrong Sample Rate", and its fix is to always use 32000 Hz.

With FFmpeg, the `-ar` flag sets the sample rate, so convert your file with `-ar 32000`:

```cmd
ffmpeg -i input.wav -f s16le -ar 32000 -ac 1 output.pcm
```

The same number applies in code: the `sampleRate` argument of `IZoomVideoSDKAudioSender::send()`, the method that delivers your PCM audio to the session, must be 32000.